**Claude has a `delete` command for memory, so is cleanup already handled?**

*I figured the model prunes its own files and I can skip a cleanup job.*

Keep the cleanup job. Claude's memory tool does include `delete`, and the tool description tells Claude to keep the memory directory organized, but expiration is one of the safeguards that belongs to your application. The files live in storage you control, and your code runs every operation on them.

The recommended practice is to periodically delete memory files that haven't been accessed in a long time. The criterion is last access, so a file that still gets read stays, while one nobody has opened for a long stretch goes. How long counts as "a long time" is your decision.